A machine shop has toolpath simulation software installed on its own servers and wants an agent to run it there. The lead developer drew a plan in which the entire agent, reasoning and all, moves onto those servers.

Half of that plan matches Claude Managed Agents. A self-hosted sandbox is the right choice when tool execution has to happen in your own infrastructure instead of Anthropic's. It is selected in the environment, the template that a session's `environment_id` points to:

```
config: {type: "self_hosted"}
```

With that setting, `bash`, file operations and code execute in a container the shop controls, so the simulation runs on the shop's servers. The other half of the plan needs correcting: the agent loop stays on Anthropic's side. A worker that polls outbound links the shop's container to it.